Early-stage social entrepreneurs and early-career entrepreneurs are the groups served by two partnerships Anthropic announced alongside its fall Claude for Small Business release. The first group is backed worldwide by Echoing Green, which Anthropic is partnering with as it brings Claude into its new AI-focused programming. For the second, the aim is to help 20,000 people build businesses with Claude over the coming years. That effort is The DO's new program IncuVersity, of which Anthropic said it is a founding partner.